Eight parallel HubSpot API searches were firing at the same time, and further queries were skipping rate-limit protection by using raw fetch instead of the project's rate-limited wrapper. Those were the findings in the diagnosis of a bolt.new developer's waterfall graph bug, which had survived five-plus attempts with the previous model. According to Anthropic's February 9, 2026 article on pre-launch testing, the model that diagnosed it on its first try was Claude Opus 4.6.